# Specification: an operator console for supervising an agent

This console lets one operator direct a session in Claude Managed Agents (beta). Each control sends one user event.

**Compose box.** Sends `user.message`, which takes text, image, or document content. Replies are drawn from the content blocks of `agent.message`.

**Goal field.** Sends `user.define_outcome`, which defines an outcome for the agent to work toward.

**Approve and Deny buttons.** Both send `user.tool_confirmation`. They are shown when a permission policy requires confirmation of a call, whether the tool is an agent tool, an MCP tool, or a custom tool.

**Stop button.** Sends `user.interrupt`. The label must not promise a full shutdown: the running agent stops, but no workflow run ends. If the agent has dynamic workflows turned on, the console follows runs through the `workflow_run.*` events on the session's stream.

Two further user events come from the backend, not from a control. When `agent.custom_tool_use` arrives and the call is allowed, the backend runs the custom tool and answers with `user.custom_tool_result`. The event `user.tool_result` is needed only for sessions with `self_hosted` environments, where the integration provides `agent_toolset` results; the SDK helpers and CLI handle that automatically.

**Tool panel.** Each `agent.tool_use` (prebuilt tool) or `agent.mcp_tool_use` (MCP server tool) opens a row that shows how the call was evaluated. The row reads `evaluated_permission`, spelled `evaluatedPermission` in Java and PHP and `EvaluatedPermission` in C# and Go. It also reads `evaluation` (`Evaluation` in C# and Go) and stays valid when that field is absent, which sometimes happens. Output fills in later from `agent.tool_result` or `agent.mcp_tool_result`.